**Runbook entry for project tag `404`s: list of causes?**

*On-call needs something short.*

For the Admin API project tag endpoints (beta, eligible Claude Enterprise organizations), which read and set cost-reporting labels on claude.ai projects, four kinds of project are named as returning a `404` error:

1. Projects protected with trusted devices
2. Deleted projects
3. Projects that belong to another organization
4. Projects that claude.ai creates for a feature of its own

Add a line under the list saying that it isn't exhaustive: requests for other projects can return `404` too, so on-call shouldn't assume that one of the four always explains the error. It's also worth noting what isn't on the list. An archived project isn't a cause, because its tags can be read and set like those of any other project.